**Two ways to terminate TLS for SPIRE's key endpoint**

Anthropic reads a SPIRE trust domain's discovery document and signing keys (JWKS) over HTTPS in `discovery`-mode Workload Identity Federation, so something has to terminate TLS. Either a load balancer does it, or the SPIRE OIDC Discovery Provider does it itself through built-in ACME support. Whichever you pick, the hostname used in SPIRE Server's `jwt_issuer` must be listed in the provider's `domains`. This configuration takes the built-in route with an `acme` block:

```text
domains = ["oidc-discovery.prod.example.com"]

server_api {
    address = "unix:///run/spire/sockets/private/api.sock"
}

acme {
    email        = "platform@example.com"
    tos_accepted = true
}
```